**Seeing how a workflow organized its work**

After a Claude Code dynamic workflow finishes, its JavaScript orchestration script remains on disk and shows how the work was divided among subagents. A Python Agent SDK program can read it once it knows the location. The Claude Cookbook example saves the path during the run as `info["script_path"]`, matching it in plain text (a convenience rather than a stable API), and checks that the file exists before reading. The path itself comes from the result of the Workflow tool.

```python
path = info.get("script_path")
if not path or not Path(path).exists():
    print("No workflow script was generated in this run.")
else:
    print(Path(path).read_text())
```